**Worked example: a person's mod meets a tool call**

Take a Claude Code session where the built-in `sec-default` mod is seated, and a person has installed a mod of their own. That mod belongs to the `user` tier.

Its loading changes the session. Before it, the built-in copy's hooks on `tool.call`, `tool.run`, `agent.call`, `prompt.submit`, `fs.write`, `fs.stat`, `fs.list`, `process.run` and `process.spawn` counted as absent. Now that a `user`-tier module is present, every one of those events runs its chain of hooks.

*Case one: the mod answers a verdict.* The model makes a tool call that a settings rule denies, and the mod's hook on `tool.check` tries to loosen the verdict. This is the situation that the protection "Deny rules hold" addresses, since its subject is a person's hooks answering `tool.check` or `tool.judge`. The deny stands.

*Case two: the mod runs the model's call early.* A second protection, "The model's call waits for its check", keeps the mod from carrying out the call before the permission check allows it.

*Case three: the mod calls a tool itself.* A `$.tool.call` or `$.mcp.call` that the mod makes on its own account lies beyond "Deny rules hold". An administrator who wants control over it uses `allowManagedModsOnly`, which keeps a person's hooks module from loading.

If the administrator sets `allowModsToOverrideDenyRules` to `true` in managed settings, the first two cases change together. The mod may answer over the deny, and all of "The model's call waits for its check" is lifted as well.